**Q: We run three copies of our store's MCP server and keep carts in memory for 24 hours. Seconds after a cart is created, `add_item` sometimes says no cart matches the `cart_id`. What's going on?**

In-memory storage is the cause. When you run several copies of an MCP (Model Context Protocol) server, the next tool call might go to a different copy from the one that created the cart. That copy has nothing in its memory matching the handle, the `cart_id` that Claude sent back. Memory has a second weakness: anything kept there is lost when the server restarts.

Save what your tools create in one database that all copies share. Every copy can then look up the same `cart_id`. This rule applies to any hosted MCP server that uses handles.